A finance team's developer lets the client continue cut-off replies on its own. One continuation errors out, her code retries, and she finds a tool ran twice and the output was charged twice.

That matches how message threads (beta) work in the Anthropic Go SDK. An automatic resume happens when `betaresumption.WithResumes` or `ResumeIf` is on the client. After an automatic resume fails, or after the caller leaves its stream, trying again starts the call over. Output is billed again and tools can run again. The thread keeps that call's container, and its `System` and `Tools` if the call created the thread. She must pass the call's other params and its request options again when she retries.